`claims.google.compute_engine.project_id` can be tested in the `condition` of an Anthropic federation rule to pin the Google Cloud project for Google Kubernetes Engine (GKE) workloads:

```text
claims.google.compute_engine.project_id == "my-project"
```

The expression restricts the rule to the nodes of one project, here `my-project`. It applies to Google identity tokens requested with `format=full`. In Workload Identity Federation (WIF), where such a token is exchanged for a short-lived Claude API access token, the project check is added on top of an exact `claims.sub`, a pinned `claims.email` and a pinned `audience`.